**Where the token for listing a workspace's service accounts comes from**

Listing the service account members of a workspace through the Claude API calls for an `org:admin`-scoped OAuth access token, since Admin API keys are turned away. Two routes supply such a token for the beta endpoint List Service Account Workspace Members (`GET /v1/organizations/workspaces/{workspace_id}/service_accounts`). One is a rule for workload identity federation, abbreviated WIF. The second is logging in with that scope requested:

```bash
ant auth login --scope org:admin
```